At a regional credit union, all outbound web traffic passes through one HTTP forward proxy, whose default profile closes connections after a fixed time and caps how much data each one carries. A developer there wants Claude to reach an in-house branch-locator MCP server and is drafting a ticket for the network team.

An MCP tunnel in Claude Enterprise can work behind such a proxy. The tunnel stack's setup component and its tunnel client can both connect to Anthropic through it. This forward proxy is a different thing from `mcp-proxy`, the stack's own proxy.

The ticket should ask the network team to apply the forward proxy settings that the tunnel stack requires. One of them has no exceptions: every forward proxy must set no time limit and no size limit on the connection. The credit union's default profile therefore can't be used for the tunnel's connection as it stands.